Before an integration that reads both events and chat content reaches production, every call it makes can be rehearsed in a test setup. That setup needs two organizations sharing one parent: one Claude Console organization and one Claude Enterprise sandbox organization. Event queries against the Activity Feed go through an Admin API key, while requests for projects, files, chats, and sessions go through a Compliance Access Key. The linked pair is the sandbox that covers every Compliance API endpoint.